**Comparison: Mantic's question-draft tools and scenario tools**

Mantic's Claude marketplace listing names 24 tools in total, spread over forecasts, forecasting question drafts, scenarios, dashboards and search. Ten of them belong to two groups compared here: six for drafting forecasting questions and four for scenarios. Since only the names are listed, the comparison rests on the verbs and nouns in each identifier.

| Leading verb | Question drafts | Scenarios |
|---|---|---|
| draft or propose | `draft_questions` | `propose_scenarios` |
| create or add | `create_question_draft`, `create_question_from_draft` | `add_scenarios` |
| get | `get_question_draft` | `get_forecast_scenarios`, `get_scenario_cdfs` |
| list | `list_question_drafts` | none |
| replace | `replace_question_draft` | none |

The drafting group uses five different verbs (draft, create, get, list and replace), and the scenario group uses three (propose, add and get). Drafts have a listing tool and a replacement tool, whereas no scenario tool begins with `list` or `replace`.

Retrieval runs the other way. Scenarios have two `get` tools against one for drafts. One of the two, `get_forecast_scenarios`, ties scenarios to a forecast in its name. The other, `get_scenario_cdfs`, refers to CDFs, or cumulative distribution functions.

The remaining 14 of Mantic's 24 tools cover forecasts, dashboards and search.